Estimating a project for an events agency, Mei needs a rough sense of how much ground her developers would cover if they wrapped a video platform's meeting features, and which areas are heaviest.

The Meetings API inventory in the partner-built Zoom plugin, found in Anthropic's anthropics/knowledge-work-plugins repository, supplies counts. It covers 183 endpoint operations, 128 path templates and 19 tags. A tag groups related endpoints, and one path can carry several operations: `/devices/{deviceId}` accepts GET, PATCH and DELETE.

The six largest tags are:

| Tag | Operations |
|---|---|
| Webinars | 53 |
| Reports | 23 |
| Cloud Recording | 17 |
| Devices | 13 |
| Meetings | 13 |
| Invitation & Registration | 10 |

Webinars is more than twice the size of Reports, the next tag, so Mei has the team read those 53 operations first when sizing the agency's webinar work.